In Anthropic's single-agent-loop-kit, a skill's description is said to carry the most weight, because it is the only part the agent sees before it decides whether to load the skill. The kit gives three rules for it. It should state what the skill covers and when to load it, in the words a user would use. It should be a sentence or two long. It should be distinct from every other skill's description, since, in the kit's words, "Two skills that sound alike will be picked at random."